A finance analyst sets up an AI agent in her company's Notion workspace to try out on a few draft tasks. She wonders whether coworkers will be able to find and use it the moment she creates it, before she has finished deciding what it should do.

They will not, according to Notion product manager Eric Liu. In External Agents, the Notion feature built on Anthropic's Claude Managed Agents (a suite of composable APIs for building and deploying agents at scale), every agent a user creates is locked down from a permission standpoint by default. It starts private. To let anyone else use it, the analyst has to share it explicitly. Liu gave this default as part of his answer when Anthropic asked how Notion makes sure teams of Claude agents, mostly running on triggers, act safely.